**Q: If Claude adds a column for me, it just pastes in numbers, right? So I'd have to redo it whenever our rates change?**

No. When Claude for Excel builds a calculated column, it writes actual Excel formulas, not static values that you would have to update manually. You describe what you want calculated, and Claude writes formulas that reference the right cells and apply conditional logic, for example by job level or department.

Because those formulas stay connected to your assumptions, the calculations update automatically if the assumptions change later. In Claude Academy's HR headcount planning tutorial, for instance, the new column's formulas referenced rates on the Assumptions tab. Claude for Excel is available on all paid plans.